**Which Claude APIs understand the `search_result` block at all?**

*I'm sketching the architecture for a help-center bot and haven't chosen an API yet. Before I do, I'd like to know where I'm allowed to send passages from our articles as search results.*

You have two candidates, and they differ in placement. A `search_result` block carries a `source`, a `title` and text `content` from your own material.

- **Messages API:** takes the block inside a tool result or directly in a user message.
- **Managed Agents:** takes the block only in tool results, for example a `user.custom_tool_result` event. A `user.message` event can't carry it.

Managed Agents has two more differences to weigh. Every block must include `citations`, with `enabled` set to `true`, and its `agent.message` events don't include citations even then.